**`CLAUDE_GATEWAY_KEY_EXCHANGES` in Claude apps gateway**

`CLAUDE_GATEWAY_KEY_EXCHANGES` is an environment variable of Claude apps gateway that lets you return to the X25519 TLS key exchange. From v2.1.354, the gateway opens TLS connections with a P-384 key exchange in place of X25519, and an upstream or proxy may close or ignore those connections. Requests then fail or hang, and the log shows `all upstreams failed`, for example after `ECONNRESET: The socket connection was closed unexpectedly` or `EPROTO: The TLS handshake failed`. Add this to the gateway's environment variables:

```
CLAUDE_GATEWAY_KEY_EXCHANGES=X25519MLKEM768:X25519:P-256:P-384:MLKEM1024
```